Whether someone who opens a share link sees the chart Claude drew depends on where it was made and how they open it. For a shared chat, the recipient has to be logged in and using web or desktop. For a Cowork session, the visual won't render for other people via the link, because the session runs locally. These rules govern sharing of custom visuals, the beta feature that puts diagrams and charts inline in Claude's replies.